**Q: I saw something called Bubble in the Claude marketplace. What is it for?**

Bubble is a plugin in the Claude marketplace for building web apps and native mobile apps on the Bubble platform while working from Claude. The database, user accounts and hosting are included, so they come with the app. Bubble's listing also says that you can see every part of the app and change it visually, which means the result of your conversation with Claude is something you can inspect and edit yourself. The plugin works through the Bubble MCP, a beta connection that lets Claude build in your Bubble account.